**The diagnosis header is best-effort**

The diagnosis header is a Claude API response header that can accompany a dropped preserved `thinking` block. It is unpublished and best-effort, so it may not arrive even when a block was dropped. The dependable record is `input_transformations` in the response body, which is the contract for detecting drops and is returned when the request carries the `thinking-binding-controls-2026-08-01` beta. A pipeline that relies on the header alone misses each drop for which the header was absent.